**Q: In interactive Claude Code I type `/context` to see what's filling the window. What's the programmatic version in Python?**

Await `get_context_usage()` on a `ClaudeSDKClient`, the conversation class of the Python Agent SDK (`claude-agent-sdk`). The result is a `ContextUsageResponse` that splits context window usage by category, by skill, and by tool, and it contains the data you would see from `/context` in an interactive session.

```python
usage = await client.get_context_usage()
print(usage)
```

Be aware of what happens behind the call. Claude Code sends several token-counting API requests to work out the breakdown, and none of them show up in the message stream, so logging the messages you receive won't reveal them.